To display a Claude Enterprise member's $500.00 USD limit correctly, an admin tool has to convert the string `"50000"`: read it as a decimal number, then divide by 100. The conversion is needed because the Spend Limits API writes all money as strings in minor units of the currency in which the organization is billed, which means cents for USD. When the values are large, decimal parsing is the right choice and binary floating-point is the one to stay away from. The fields `amount` and `period_to_date_spend` both use this minor-unit string format.